**A red "/rc failed" indicator in the Claude Code footer**

Red text reading "/rc failed" that stays in the Claude Code footer signals a connection failure. A related error, "not yet enabled", states its reason, which may be org policy, stale entitlement, a check failure or a gate. Both messages took this form on June 15, 2026 with version 2.1.178, and both belong to Remote Control.